The `google_cloud` module in `anthropic::platforms` is the Anthropic Rust SDK's client module for Claude Models on Google Cloud (Anthropic managed). Its Cargo feature is spelled with a hyphen, `google-cloud`, while the module uses an underscore. The Google managed offering, Claude Models on Google Cloud (Google managed), uses `vertex` as both feature and module. Microsoft Foundry likewise uses `foundry` for both. The SDK is in beta.

```bash
cargo add anthropic --features google-cloud
```

```rust
use anthropic::platforms::google_cloud;
```